An airline's crew operations assistant never pastes whole manuals into a prompt; it fetches the relevant passage only when a question calls for it. Its developer realizes that the 180 function definitions get the opposite treatment, all loaded before anyone asks anything.

Fetching information at the moment it is needed is the just-in-time retrieval principle of context engineering. The tool search tool on Claude Platform is an instance of that principle, applied to tool definitions: Claude searches the catalog and loads only the tools a request needs.

The developer puts `tool_search_tool_regex_20251119` or `tool_search_tool_bm25_20251119` in the `tools` list and marks most functions `defer_loading: true`, leaving the search tool non-deferred. All 180 definitions are still sent with each request, but deferred ones enter the context window only after discovery. This works on Claude 4.5 and later models, including `claude-sonnet-5-6`.